A note larger than 100 KB that Claude kept in Dispatch, the retired Claude Cowork beta, will appear only in the Library of the "Claude Dispatch" project and not in that project's memory. The rest of the Dispatch memory, meaning preferences, ongoing work, and notes that don't exceed 100 KB, lands in both the memory and the Library. This is how the "Copy to project" option in Claude Desktop, offered on Pro, Max, and Ultra plans, handles memory.